The path `/v1/environments/{id}/work/{work_id}` on Claude Platform on AWS maps to two AWS IAM actions (namespace `aws-external-anthropic`), depending on the HTTP method. `GET` on it needs `GetEnvironment`, which also covers `GET` on `/work`, `/work/stats` and the environment at `/v1/environments/{id}`. `POST` on it needs `ProcessEnvironmentWork`, as do the `POST` routes `/ack`, `/heartbeat` and `/stop` beneath it. Polling is the exception among reads: `GET /v1/environments/{id}/work/poll` uses the `GET` method but is authorized by `ProcessEnvironmentWork`.